# How to serialize `fallbacks` entries in your own client library

If you call the Claude API without Anthropic's SDK, your serializer decides whether an unset field is omitted or sent as `null`. For server-side fallback (beta), which retries a classifier-refused request on the models in `fallbacks`, that decision changes results.

**Step 1. Learn the resolution order.** Under `server-side-fallback-2026-07-01`, an attempt finds `thinking`, `speed`, `output_config.effort`, and `output_config.task_budget` in its entry first. Next comes the request's value, provided the fallback model supports it. Last is that model's default, applied with no error.

**Step 2. Omit unset fields.** A `null` on an entry skips the request's value and lands on the model default. This output therefore wipes the caller's settings on every entry built the same way (`MODEL_ID` is a placeholder):

```json
{ "model": "MODEL_ID", "thinking": null, "speed": null, "output_config": null }
```

Emit this instead, which matches the SDK's practice of leaving unset fields out:

```json
{ "model": "MODEL_ID" }
```

`max_tokens` is the exception, since `null` there counts as not set.

**Step 3. Protect the structured outputs format.** The request's format carries over to the attempt unless the entry clears it. With `server-side-fallback-2026-07-01`, a `null` `output_config` or a `null` `format` clears it, so the first snippet also removes the format.

**Step 4. Branch on the beta if you support both.** `server-side-fallback-2026-06-01` differs in these ways:

- `null` on an entry counts as not set.
- An entry's `output_config` replaces the whole object instead of combining field by field, so an `output_config` without `format` clears the format.
- A request-level `thinking`, effort, or task budget that the fallback model doesn't support is a 400 error. Set the whole field on the entry to fix it.